Back from a month of fieldwork, a geologist can't remember how far she got with connecting a chat bot to Claude Code.

Running `/telegram:configure` with no arguments gives her the picture. This skill, part of the Telegram plugin in Anthropic's claude-plugins-official repository, tells Claude to read both state files and report:

- whether the bot token is set, showing only the first 10 characters, masked like `123456789:...`
- the DM (direct message) policy and what it means in one line
- the allowed senders, with a count and display names or IDs
- any pending pairings, with their codes and display names

Claude is told to end with a concrete next step based on that state. If the token is set, the policy is pairing and nobody is allowed yet, the step is to DM the bot and approve the returned code with `/telegram:access pair <code>`.